A team lead named Mei wants a "last changed" column beside each of her group's cloud-run Claude sessions. She has been showing the start time, which makes a long-running session look stale.

The Compliance API's List remote sessions endpoint (`GET /v1/compliance/apps/sessions/remote`) covers Cowork sessions running in Anthropic-managed cloud environments, and each entry carries two timestamps. `created_at` tells when the session was created, and `updated_at` tells when it was last modified. The second is the one for her column:

```json
"updated_at": "2026-01-02T03:04:05.000000Z"
```

The value is an RFC 3339 timestamp in UTC, so Mei converts it before showing local time. One change does not register: the `slack` object of a Claude Tag session can change or become null without that alone moving `updated_at`. Results are sorted newest first by `created_at` unless the request sets `order_by=updated_at`, which requires `updated_at.gte` or `updated_at.gt`.